**I figured every compliance activity traces back to one of our users or keys, but I'm seeing `system_actor` and `agent_actor`. What are those?**

Some activities in the Claude Compliance API have an `actor` that is neither. A `system_actor` is automated background processing by Anthropic systems, acting with no user or customer credential, and its optional `service` field names the process when known. An `agent_actor` is an agent working under its own identity instead of a user's, identified by an `agent_id` such as "cagt_01HX...".

Two more types may appear in `GET /v1/compliance/activities` records. The `anthropic_actor` type has an optional `email_address` that can be null. The `scim_directory_sync_actor` type has `directory_id` and `workos_event_id`, plus an optional `idp_connection_type`.